# scVI and scANVI Compared in the scvi-tools Skill

Two models in the scvi-tools skill of the Bio-Research plugin (repository anthropics/knowledge-work-plugins) work on single-cell RNA sequencing (scRNA-seq) data. The skill's model selection guide separates them by whether the data carries labels.

| | scVI | scANVI |
|---|---|---|
| Data type | scRNA-seq | scRNA-seq plus labels |
| Integration style | Unsupervised | Semi-supervised |
| Other primary uses | Differential expression, imputation | Label transfer |

## Running scVI

In the skill's example workflow, an scVI model is trained after the data has been validated and prepared. Preparation here means quality control and the selection of 2000 highly variable genes.

```bash
python scripts/validate_adata.py raw.h5ad --batch-key batch --suggest
python scripts/prepare_data.py raw.h5ad prepared.h5ad --batch-key batch --n-hvgs 2000
python scripts/train_model.py prepared.h5ad results/ --model scvi --batch-key batch
```

## Running label transfer with scANVI

Label transfer has a dedicated script. Its three arguments are a reference model directory, a query file and an output directory, in that order.

```bash
python scripts/transfer_labels.py ref_model/ query.h5ad results/
```

## Integrating several datasets

A separate script handles multi-dataset integration, and its argument order differs from that of the label transfer script. The output directory is written first, and the dataset files follow it.

```bash
python scripts/integrate_datasets.py results/ data1.h5ad data2.h5ad
```

For detailed steps, `references/scrna_integration.md` treats batch correction with both scVI and scANVI, while `references/label_transfer.md` treats reference mapping with scANVI.